**I'm new to admin work on Claude Enterprise. What kind of key do I need to download a plugin's archive through the API?**

Two kinds of credential work with Download Plugin Version Archive (`GET /v1/organizations/plugins/{plugin_id}/versions/{version}/content`), an endpoint of Anthropic's Plugins API for Claude Enterprise organizations. The first is an Admin API key that carries either the `read:plugins` scope or the `read:org_audit` scope. The second is a Compliance Access Key with the `read:compliance_org_data` scope. That second option has a condition attached: the endpoint accepts `read:compliance_org_data` only while the Compliance API is enabled. The two Admin API key scopes carry no such stated condition.